A consultant has pointed a client's shopping agent at a cloud platform and set the main model id correctly. Reviewing the setup, he remembers that the underlying command-line tool also makes calls to a smaller model, and he wonders how to name that model in the platform's own id format.

The deployment guide in Anthropic's commerce-agents repository covers this for the Agent SDK runtimes: set `ANTHROPIC_DEFAULT_HAIKU_MODEL` when the platform needs its own id for the Claude Code CLI's small-model calls. Like the other platform settings, it goes into `options.env` before the client opens.

```python
options.env.update({"ANTHROPIC_DEFAULT_HAIKU_MODEL": "claude-haiku-4-5@20251001"})
```

That value has the Vertex AI form, with `@` before the date. These environment variables belong to Claude Code rather than to the repository, and Claude Code's documentation is the reference for them.